Rosa runs IT for a furniture maker whose teams use Claude in Slack all day. Finance asked her to cap the cost, both overall and for one very busy support channel. She searched Claude Tag admin settings at `claude.ai/admin-settings/claude-tag` and found no money controls.

Claude Tag spend limits are kept on their own page, the usage page at `claude.ai/admin-settings/usage/claude-tag`, which an admin changes. Rosa will find four things there: the organization-wide spend limit, the default spend limit for channels, limits for individual channels, and how much each channel has spent against its limit. The organization-wide limit covers finance's overall cap, and a per-channel limit handles the support channel.

One exception applies: an organization that bills through a reseller doesn't have this page available.